Tomasz administers Claude for a company whose organization is set up with zero data retention (ZDR). He is updating the internal guide and has drafted a line saying that everything staff make in Claude Cowork from August 19, 2026 onward behaves like an ordinary artifact. He wants to confirm it before publishing.

That line would be wrong for his company. In general, live artifacts are artifacts made in Cowork before August 19, 2026, and later ones work like any other artifact. However, organizations with any of three setups keep using live artifacts: customer-managed encryption keys (CMEK), zero data retention (ZDR), or a HIPAA-ready configuration. Because his organization uses ZDR, Tomasz should write that staff continue to use live artifacts in Claude Cowork, and keep the live artifact instructions in the guide.